Single-responsibility roles are what Anthropic's Agent SDK workshop (anthropics/agent-sdk-workshop) recommends for sub-agents, the specialists to which a main agent delegates work. Sub-agents work best when they are focused on one job. "Researcher" and "fact-checker" are good examples. An "assistant that does everything" is a bad one, because it is just another main agent.